While writing error handling for a newsroom headline tool, a developer hits a message saying that thinking is disabled and suggesting she enable it. She is puzzled: her request to Claude Sonnet 5.5 sent `"between_tools"`, and the word "disabled" appears nowhere in it.

Claude API errors about the `"disabled"` and `"between_tools"` thinking types come back as 400 `invalid_request_error` responses, so her handler can look for that status and error type. Two phrases in the messages have a specific meaning. "Thinking is disabled" includes `"between_tools"`, the value Claude Sonnet 5.5 takes to turn thinking off. "Enable thinking" refers to adaptive thinking.

To follow that suggestion, she either leaves `thinking` out of the request or sends:

```json
{"thinking": {"type": "adaptive"}}
```